Claude Tag creates a distinct identity for each private channel, while the public channels in a workspace share one workspace-level identity. An identity is the set of connections and skills that Claude holds. Memory and access respect these boundaries, so what Claude learns in a private channel never appears in the wider workspace. As an example, Claude's identity in a legal channel can't reach code that wasn't granted there.